**Tracing a spend cap change to its author**

When a cap on a Claude apps gateway changes, there is a record of what it was, what it became, and who did it. A change made with an `x-api-key` is labeled `admin-key:<id>`, which is why each automation should get its own key; a human admin's bearer token is labeled `oidc:<sub>`. The gateway writes this before/after row for every admin API mutation within the transaction that makes the change, and the row goes to `admin_audit`.